**Limiting what Claude looks up in VS Code**

Suppose you want a say before Claude reads your terminal, and you never want it to list your tabs, two lookups that the Claude Code VS Code extension offers from version 2.1.339. Put the terminal tool under `ask` and the tab tool under `deny` in `~/.claude/settings.json`:

```json
{
  "permissions": {
    "ask": ["mcp__claude-vscode__getTerminalCommands"],
    "deny": ["mcp__claude-vscode__getOpenEditors"]
  }
}
```

Denying the tab tool does not stop the open file or selected text from reaching Claude. For that, turn off the Attach Open File setting and the Attach Selection setting; the latter requires Claude Code v2.1.300 or later.